**Review of a draft runbook for Enterprise Frontier Safeguards**

A teammate drafted this runbook for enabling Enterprise Frontier Safeguards (EFS, in beta) on a busy Claude Platform workspace:

```
1. Attach our key to try it out; detach it if we don't like it.
2. Save, then report that our key now encrypts the data.
3. Borrow the bucket for now; move it to another organization later.
4. Let Anthropic keep reviewing flagged cases.
5. Look at the Compliance API setting next week.
```

**Line 1.** A customer-managed key, once created, registered and selected under **Encryption key**, can't be trialed. Attaching it is permanent, and some features turn off as a result.

**Line 2.** This workspace already serves traffic, so the key can need up to a day after the save to take effect. Hold the report accordingly.

**Line 3.** The bucket gets tied to this organization once a workspace uses it. Assume it stays that way and choose a bucket meant for this organization.

**Line 4.** EFS doesn't allow this. The Claude Console turns Anthropic Human Review off on save, and reviewing the Safety Cases that Anthropic sends becomes our responsibility. Replace the line with the names of the reviewers.

**Line 5.** Move this to the top. The Compliance API has to be on before requests are sent and has to remain on. Anything sent while it is off has no Transcript, which leaves our reviewers unable to review those requests later.